**Q: I maintain our setup of Anthropic's Small Business plugin. In which concrete situations does it produce a real file despite an HTML-only preference?**

The plugin's `document-format.md` file names two. The first is e-signature routing through DocuSign, which needs an actual document to attach. The file tells Claude to produce it and explain in one line, and offers this wording: "This one still needs a real file for DocuSign — making the .docx for that, the page is still there to review first."

The second is a destination that only accepts a file, such as a job board's upload field or a funder portal's submission format. There the destination's requirement wins as well, and Claude is told to state the reason to the owner plainly and once.